**Q: On my work Windows laptop, `claude --bg` dies with "EUNKNOWN: unknown error". How can an error be unknown, and what's behind it?**

`EUNKNOWN` means Windows refused to start a program and returned an error code that has no standard name. In Claude Code you see it when starting a background session with `/background` or `claude --bg`:

```text
Couldn't reach the background service (spawn background service: EUNKNOWN: unknown error, uv_spawn) — run 'claude daemon status'
```

Some accounts see `daemon` where this message says `background service`, and the meaning is the same. The usual trigger is a software restriction policy, such as Group Policy or AppLocker, that blocks the program being started.